# Briefing: failures and requests in Zoom AI Query on Windows

**Scope.** This briefing covers the places where an app on the Zoom Meeting SDK for Windows learns that AI Query, the AI Companion feature for questions about meeting content, didn't go through. It rests on the AI Companion example in the partner-built Zoom plugin in anthropics/knowledge-work-plugins. Every callback named here belongs to `IMeetingAICompanionQueryHelperEvent`.

**The feature didn't start.** The SDK calls `onFailedToStartQuery(bool bTimeout)`. The flag separates a timeout (true) from a declined request (false).

**The user can't send questions.** Two callbacks concern the send-query privilege. `onFailedToRequestSendQuery(bool bTimeout)` reports a failure to get it. `onSendQueryPrivilegeChanged(bool canSendQuery)` reports a change in either direction, with false meaning that the user lost the ability to send and true meaning that the user can now send.

**The answer carries an error.** Arrival of an answer item doesn't establish success. The example shows the answer only if the item's `GetErrorCode()` equals `MeetingAICompanionQueryRequestError_OK`, and it reads `GetErrorMsg()` for every other code:

```cpp
MeetingAICompanionQueryRequestError errorCode = pQueryItem->GetErrorCode();
if (errorCode == MeetingAICompanionQueryRequestError_OK) {
    // Display answer to user
} else {
    const zchar_t* errorMsg = pQueryItem->GetErrorMsg();
}
```

**The receiving side of requests.** Requests have callbacks of their own, each with a matching handler type. `onReceiveRequestToEnableQuery` takes an `IMeetingApproveEnableQueryHandler*`, `onReceiveRequestToStartQuery` takes an `IMeetingApproveStartQueryHandler*`, and `onReceiveRequestToSendQuery` takes an `IMeetingApproveSendQueryHandler*`. The example groups a fourth with them, `onQueryEnableActionCallback`, whose argument is an `IMeetingEnableQueryActionHandler*`. All four are overridden with empty bodies in the example.